**How can I tell that effort is set too high in Claude Code?**

*I've been running Claude Code at a high effort level for weeks, and honestly the results look fine to me. Is there any downside I'm missing, or am I worrying over nothing?*

There can be one, and it is easy to miss because it may not show on every prompt or task. When effort, the amount of resources the model is told to spend, exceeds what the task needs, the model uses more tokens than necessary and takes longer to respond. Watch for a pattern of overthinking, or of the model identifying more tasks than you assigned. A high level signals that the work you are describing is really complex and difficult, and the model treats it that way.